**Startup content in Claude Code**

Startup content is what Claude Code loads into the context window before the user types a first prompt. It includes the system prompt, environment info, CLAUDE.md files, auto memory (the `MEMORY.md` file), MCP tool names and skill descriptions. AGENTS.md files can load in place of CLAUDE.md. A user's own setup can add more at this stage, such as an output style or text passed with the `--append-system-prompt` flag.